Trial and error is how a developer of a stargazing planner for amateur astronomers has been learning what Claude can do on Amazon Bedrock. She adds a capability to a request, sends it through `InvokeModel`, and waits to see whether it fails.

Claude Platform's documentation answers the question before any request is sent. Find the feature in the Features overview, open its page, and read the Availability section there. The entry to look for is labeled "Amazon Bedrock (`bedrock-runtime`)", which is the name for the endpoint that serves the `InvokeModel` and `Converse` APIs.

The label matters because Bedrock also has a separate `bedrock-mantle` endpoint, which uses the Messages API at `/anthropic/v1/messages`. Some features work only on select models, and for several of them the `bedrock-runtime` entry is where those models are listed.